Runner and session traffic in a Claude Code self-hosted environment (public beta for Team and Enterprise plans) doesn't need `claude.ai`, yet some operator tasks do. The way to handle them is to work from a host that is allowed to reach `claude.ai` and leave session-container egress as narrow as it was. Fetching `install.sh` at install time is one such task, done by the one-line installer. Signing in for CI dispatch, the guided setup or `doctor`'s signed-in mode is the other, done by interactive `claude auth login`.